No deposition outline should be built for a matter that has not passed a conflicts check, according to the litigation-legal plugin in Anthropic's claude-for-legal repository. The check runs during `/litigation-legal:matter-intake`, which also adds the matter's row to `~/.claude/plugins/config/claude-for-legal/litigation-legal/matters/_log.yaml`. A missing row therefore signals that intake has not happened, and Claude is instructed to decline and send the user to intake. The scripted refusal ends with "the conflicts check is the gate." This rule is the conflicts gate of the `deposition-prep` skill, which marks it unbypassable.